Deciding whether members may use auto mode in Claude Cowork, and whether their new chats and tasks may open in it, takes two separate controls on Team and Enterprise plans. An organization manages both from **Organization settings > Capabilities**. Access to the mode is set with **Allow "Automatically approve" mode**, while the starting mode is set with **Start new tasks in "Automatically approve" mode**. Those two settings together control what Cowork labels "Automatically approve."